**Q: Is the `ant` CLI a cut-down version of the Anthropic SDKs? I want to know what I lose by choosing one over the other.**

The choice isn't about capability. The Anthropic CLI (`ant`) and the SDKs hit the same Claude API, so the split concerns where a call lives and not what is possible. The working rule is CLI for the control plane and SDK for the data plane. The control plane is the relatively static setup that you define, configure and debug, such as agents and environments, and it suits your repository, CI and terminal. The data plane is the dynamic traffic, namely sessions and their events, which your application drives on every task or turn and which therefore sits in application code.